Users who want to search their pathology images, annotate them and get insights on them while working with Claude can find a plugin for that purpose in the Claude marketplace on claude.com. It links Claude to Concentriq LS and takes the same name, Concentriq LS. Those three activities, searching, annotating and getting insights, are the ones its marketplace listing leads with when describing what the connection is for.